Marcus belongs to the first group trying an AI coding tool at a media company, and his manager asks him where it would save the most time across the organization. He knows only his own team's chores.

Anthropic's guide "Scaling agentic coding across your organization" gives pilot users exactly this task: identify repetitive coding workflows that Claude Code can automate. The method is to engage with development teams, DevOps engineers and technical leads across the organization and understand their pain points.

The guide lists examples of work that consumes significant developer time: boilerplate code generation, test suite creation, documentation updates, code refactoring tasks, API client generation, dependency updates and routine bug fixes. Marcus books short conversations with people in each of the three groups and brings that list along as a starting point for the discussion.